Two oddities puzzle a parking garage operator's developer. Some Claude responses that used a tool never produced a review request, and one rate-analysis task produced several requests when he expected one.

Both fit how Inference hooks works for Claude Enterprise organizations, the only ones that have it. The tool call frame, which asks the AI security server for a verdict on Claude's tool calls, isn't guaranteed to list everything. Some calls might be left out, and a response made up only of such calls produces no tool call frame at all. His log therefore shouldn't be treated as a full record of tool use.

The extra requests can come from scripts. Code that Claude runs in the code execution tool can make tool calls too, and Anthropic sends those in separate tool call frames before they run. His handler should judge each of these frames as it arrives.